AI Fluency, in Claude Academy's description, aims at a particular quality of interaction between a person and AI systems. Four words define that quality: effective, efficient, ethical and safe. The practical skills, knowledge, insights and values that a person develops as part of AI Fluency are meant to help them interact with AI in ways that meet those four descriptions.